An invoice for API usage lands on the desk of a bakery-supply wholesaler's operations head, who remembers signing off on tests to make the Claude API order-intake assistant faster. She cannot tell whether the testing stayed inside what she allowed, and the developer's notes list only timings.

A measured latency search, in which many changes are compared on an eval, gives those figures a fixed home in its report. The section called "the rules written beforehand" records the decision rules written down in advance, and it also states the measuring budget that was approved and how much of it was spent. The developer puts both amounts there. That budget pays for running the measurements, and it is agreed in dollars and time. It is separate from the cost limit per task, which is its own decision in the plan.